Lena maintains a dashboard for a publishing house. After relabeling a connected bucket, her code patches its cached row by hand with the text the user typed and ignores whatever the server sent back.

The reply already holds the record she wants. The Claude API's beta Update External Storage endpoint returns a `BetaExternalStorage` object, which describes a bucket in the organization's own cloud account. An example 200 response:

```json
{
  "id": "estrg_01SDCCSbTxrXDpWc1phhtcfK",
  "created_at": "2024-10-30T23:58:27.427722Z",
  "display_name": "display_name",
  "provider_config": {
    "account_id": "111122223333",
    "bucket_name": "acme-safety-retention",
    "region": "us-east-1",
    "type": "aws"
  },
  "setup_template_version": "2",
  "status": {"type": "pending_configuration"},
  "type": "external_storage",
  "updated_at": "2024-10-30T23:58:27.427722Z",
  "user_profile_id": "uprof_01SDCCSbTxrXDpWc1phhtcfK"
}
```

Lena can refresh the row from this body, reading `display_name` and `updated_at` directly. In this example `status` is an object with its own `type`, separate from the top-level `type` of `"external_storage"`.